Claude Opus is the model Anthropic presents for cyber defense on its cybersecurity solutions page, under the heading "Leverage powerful models for defense." Anthropic makes three claims about it there, naming no specific Opus version: Opus reads code carefully, understands real risks, and sustains the long workflows that continuous defense requires. The page also states that cyber defense powered by Claude Opus is available through Anthropic's partners.